To confirm that a page running the Zoom Meeting SDK for Web is cross-origin isolated, a developer opens the DevTools console in the browser and inspects `window.crossOriginIsolated`. Features that depend on SharedArrayBuffer (SAB) call for a result of `true`. The partner-built Zoom plugin for Claude lists this console check first in the debug checklist of its reference "Web: SharedArrayBuffer and Gallery View".